Enabling automatic prompt caching on a Claude API request means getting three details right: the value is an object, the object has a `type` key, and that key holds the string `"ephemeral"`. Automatic prompt caching is the mode in which the API caches the request's last cacheable block. The request field that receives this object is named `cache_control`, spelled in snake case in the TypeScript SDK, like `max_tokens`.

```typescript
const response = await client.messages.create({
  model: "claude-opus-5-6",
  max_tokens: 16000,
  system: changelogText, // a long changelog held in a string
  cache_control: { type: "ephemeral" },
  messages: [{ role: "user", content: "Which entries mention the parser?" }],
});
```